A partner supervising a large matter gets back a review in which most entries are marked as clearly protected. Before signing off, she asks whether she can rely on those marks as correct.

The privilege-log-review skill in the claude-for-legal litigation-legal plugin gives no such assurance. It states that it does not guarantee correctness on its ✅ calls, the mark it uses for entries it considers confidently privileged, such as a client's communication with outside counsel seeking legal advice with no third parties copied. The skill describes itself as a first pass and says the attorney is responsible for the log. Its report shows the ✅ entries as a count, with the list available on request, so she can ask for that list and check the entries herself.